`disableDirectMcpSkills` has a deadline attached for Team and Enterprise plans. MCP skills, meaning skills from MCP servers, turn on by default for those plans on January 21, 2027. An administrator who wants them to stay off in Claude Code for servers other than claude.ai connectors sets the key to `true` in managed settings before that date:

```json
{
  "disableDirectMcpSkills": true
}
```